Slack channels and workspaces that an on-call setup manages can't gain or lose a Claude Tag Bundle through the API, where either attempt gets `400`. The on-call Bundle draws the same status in both directions. These refusals belong to the attach and detach requests of the beta Claude Tag API (Claude Enterprise organizations only), and neither request modifies a channel's or workspace's settings.